A quality lead has a suspect batch and needs to know which work order produced it and where the remaining pieces physically sit. Her instinct is to open three exports and match rows herself. In the claude-for-manufacturing plugin, that question belongs to the consolidated dataset, the workbook that the `data-consolidate` skill produces.

The dataset's contract makes it authoritative for the join. It is the only place where the sources are matched on the six keys, normalized through the documented ladder, and their failures sorted into the eight mismatch classes. Anything shaped as "which records go together" is answered there and nowhere else: which parts came off which work order, where a suspect quantity sits, what a lot traces to. Going back to a raw export for this would reproduce the join by hand, which is the manual work `data-consolidate` exists to end.